**Why a new Claude Code installation can't use fast mode on a restricted network**

On a network that blocks `api.anthropic.com`, an older Claude Code installation may keep fast mode (faster output at a higher per-token cost) while a fresh one stays at standard speed. The older one can rely on the cached result of a past successful availability check, the request made before fast mode is offered on the Anthropic API. The new one has no such result to fall back on when its check fails. In that situation `/fast` reports "Fast mode unavailable due to network connectivity issues".